**Resuming a `claude -p` session without running a deferred tool call**

When a hook has deferred a tool call in Claude Code, picking the session up again with `claude -p --resume` or `--continue` can run that call. A host that does not want the call to run gained a control for this in Claude Code 2.1.328 (November 19, 2026). The variable that prevents it is `CLAUDE_CODE_DISABLE_DEFERRED_TOOL_RESUME`.